Kenji's Model Context Protocol (MCP) server asks users for a GitHub username. One client sends the username together with an extra entry he never requested, and his strict parser rejects the whole call as invalid.

Multi Round-Trip Requests (MCP proposal SEP-2322, Final, created 2026-02-03) asks for more tolerance. In this design, the client answers a server's `inputRequests` with an `inputResponses` object. The server SHOULD treat additional parameters in that object as optional, and it SHOULD ignore unexpected information that it does not recognize or need.

Kenji changes the handler to read the `github_login` entry he asked for and skip any other key, such as `not_requested_info`. He keeps validation in place, because malformed JSON or an invalid schema should still return a `JSONRPCErrorResponse`. As the proposal does not reflect changes made after finalization, he verifies the rule in the current MCP specification.